Dmitri wrote a script that scans the Model Context Protocol (MCP) schema for retirement markers and turns them into migration tickets. It produced one ticket telling him to drop an entire sampling parameter and none about the legacy transport his server uses.

Both results follow from how SEP-2596, MCP's feature lifecycle policy (created 2026-04-17), placed its annotations. For `includeContext`, a parameter of `sampling/createMessage`, the `@deprecated` tag sits on the whole property, because per-value tags cannot be expressed on a string-literal union. The values classified as Deprecated there are `"thisServer"` and `"allServers"`, and the migration path is omitting the field or using `"none"`. The HTTP+SSE transport has no types in `schema.ts`, so its deprecation appears only in the transport prose.

A schema scan alone overstates one case and misses the other. MCP's deprecated registry, seeded with both features, lists each migration path.